A venture investor's hardest question about a drug developer is what happens if the trial nearly works. Her medical adviser can discuss endpoints and her accountant can discuss cash, but nobody follows the chain from one to the other.

Claude Opus 5.5 holds both the science and the financials in context at once, so it can reason through multi-step problems where a change in one domain cascades into another. After Claude has written its first memo from the uploaded filings, trial protocol and patents, she sends a follow-up:

```
Model what happens if Phase III misses the superiority endpoint by a narrow margin. Walk through the decision tree: does management pivot to non-inferiority? How does that cascade through the timeline, cash runway, and valuation?
```

The resulting projections reflect her documents and assumptions and may not match actual outcomes.